**Q: I maintain a Claude Code plugin, and I'd love for a companion plugin to come along when people install mine. Some people won't want the companion, though, so they should be able to remove it. Is there a way to declare that?**

List the companion under `optionalDependencies` in your plugin manifest. Claude Code 2.1.331, released November 23, 2026, added that field. Plugins named there install together with the plugin that lists them, and each one can be disabled or uninstalled on its own. Your users get the companion at install time, and anyone who doesn't want it can switch it off or uninstall it separately.